`maxEffortLevel` in Claude Code works as a ceiling and does not fix the effort level at one value. When an admin sets it, the effort level is capped at that point, but each user remains free to choose a level below the cap. Anthropic introduced the setting so admins could keep spend predictable.